**Q: I enabled compaction on the Claude API, but my agent's token count climbs exactly like before. Is it broken?**

That's expected below the trigger. With the `compact_20260112` context edit (beta `compact-2026-01-12`), context grows as it would without context management until it passes the trigger value. Only then does a summary replace the earlier conversation.

The research-agent example in the Claude Cookbook (published March 20, 2026) set a 180,000-token trigger. The first batch of file reads, about 165K tokens, stayed under it and was left uncompacted. Compaction fired at turn 4, when the second batch pushed context past the trigger. A summary of about 2,783 tokens replaced the prior turns, and context at turn 5 was 5,635 tokens. For earlier compaction, lower the trigger; the minimum is 50K tokens.